**Q: We've spent heavily on new platforms and hiring, and our digital transformation still isn't paying off. What does Anthropic's Code Modernization Playbook say gets in the way?**

Anthropic's guide "The Code Modernization Playbook" devotes a chapter to three trends that block digital transformation. The first is decreasing developer productivity. The second is difficulty with talent acquisition and retention. The third is rising technical debt and security risks. Your situation matches the one the guide describes: it says many IT and engineering organizations struggle to achieve tangible ROI (return on investment) despite significant investments in the tools, platforms and talent meant to support these initiatives. The playbook frames digital transformation as spanning technologies from cloud computing to generative AI.